Thirty days and ninety days of silence call for different responses from a sales rep. Once a contact has shown no activity in 30+ days, the relationship is cooling and a gentle check-in is appropriate. At 90+ days without activity the contact counts as dormant and may need to be re-engaged from a different angle. These two thresholds are relationship signals defined in the Contact Signals guide of the partner-built Common Room plugin for Claude.